# Worked example: one gateway configuration for Claude Desktop on 3P on three platforms

A team runs Claude Desktop on third-party (3P) through a gateway and needs the same custom header everywhere.

**Linux.** A hand-written `/etc/claude-desktop/managed-settings.json` lists keys at the top level under their configuration-reference names, with neither a wrapper object nor nesting:

```json
{
  "inferenceProvider": "gateway",
  "inferenceGatewayBaseUrl": "https://gateway.example.com",
  "inferenceGatewayApiKey": "sk-example",
  "inferenceCustomHeaders": { "X-Tenant-Id": "acme" }
}
```

The header object is native JSON, as it would be in a bootstrap response from your bootstrap server. The Linux file also accepts string-encoded values, which lets the team reuse a profile generated for another platform.

**macOS.** In a `.mobileconfig`, the object becomes one string:

```xml
<key>inferenceCustomHeaders</key>
<string>{"X-Tenant-Id":"acme"}</string>
```

A native `<dict>` (or `<array>` for a list) is read as equivalent JSON, but the JSON string is the form that works on all platforms.

**Windows.** The same string is stored as `REG_SZ`:

```reg
[HKEY_LOCAL_MACHINE\SOFTWARE\Policies\Claude]
"inferenceCustomHeaders"="{\"X-Tenant-Id\":\"acme\"}"
```

Plists and the registry allow a string for any value, booleans and arrays included. They also allow `<true/>`, `<false/>`, `<integer>`, and `REG_DWORD`, the native forms that the app's export writes.

Several registry types don't work. `REG_QWORD`, `REG_MULTI_SZ`, and `REG_BINARY` are not read, so a key stored that way counts as unset. `REG_EXPAND_SZ` is unreadable too, and it also causes the app to treat machine policy as present.